To stop Claude from using memory outside Code for every user of a third-party (3P) deployment of Claude Desktop, an administrator adds `mcp__memory` to `disabledBuiltinTools` or uses the Memory switch in Setup. Individuals opt out through Settings, or through the + menu of a new chat. These controls govern the memory that v20.3155.1 (2026-12-24) extended to chats outside projects, even ones started before the update, everywhere except Claude for Government.